A school librarian is asked to pull materials for a World War I lesson and notices that the speech is excerpted in the plan while the political cartoon is only named. That split is what the `k12-lesson-plan-creation` skill for Claude for Teachers prescribes for social studies.

Each lesson's source set has two real sources, specifically cited by title, author, date and archive. Public-domain text, meaning pre-1929 works and government documents, gets an excerpt reproduced as a `source_card`, sized to the analysis the questions ask of it. Images, photographs, political cartoons and copyrighted text are not reproduced; they are named, with citation and where to find them, in Materials and in the phase that uses them. Each source carries one sentence on why it was chosen, and a closing sentence states the tension or contrast the pair creates.